Most service providers accept a DMCA takedown notice as pasted text or through a web form, so the notice needs to be ready to paste into an intake form or send to the provider's designated agent. In Anthropic's claude-for-legal ip-legal plugin, that content is saved as `<matter-folder>/takedown/<slug>/notice-v<N>.md`, or as a .docx if the provider accepts one. The file comes last: the draft is first previewed in chat as plain text and iterated on. This is the output step of `/ip-legal:takedown --send`, the takedown skill's send mode.